To show video in an application built with the Zoom Video SDK on Linux, developers have to write their own rendering, because the SDK will not draw the video for them there. On Windows and Mac the SDK can render video itself through its Canvas API, which Linux lacks. The Zoom plugin's `video-sdk/linux` skill, from Anthropic's knowledge-work-plugins repository, names the only route available on Linux: the Raw Data Pipe.